# Decision guide: what to do next with a Claude prompt

These four situations come up when an app on Claude Platform sends Claude's replies to users, and each calls for a different move.

**The replies are off, and you are tempted to rephrase the prompt.**
Add facts first. What comes back from Claude depends mostly on what goes in, so check for missing information before touching the wording. A dental reminder prompt that gave no practice name or phone number produced a recorded reply with bracketed blanks in their place, because Claude had no facts to put there.

**You revised the prompt and want to see whether the fix worked.**
Send it with several inputs taken from your app, then read each reply as raw text, meaning the exact characters the app would send. Look for Markdown the app can't show, blanks that no one completes, and details that users shouldn't see.

**One fault keeps appearing after the revision.**
Treat it as a sign that the prompt still leaves a question open. Find the question and answer it in the prompt, as context (what the reply is for, where it goes, who reads it), output format (what it looks like), or constraints (what it sticks to or leaves out).

**The replies you read look good, and you need to know about all your inputs.**
Build an eval. Reading a handful of replies can't tell you how the prompt does across everything your app will send. An eval is a test on your own cases, and it yields a number that you can base a decision on.

| Need | Move |
|---|---|
| Better replies | Supply the missing facts |
| A check on a specific fix | Read raw replies for several inputs |
| A stubborn fault removed | Answer the remaining open question |
| Performance across all inputs | Run an eval |